**Google v. Oracle and Warhol as fair-use touchstones**

The infringement-triage skill in the ip-legal plugin of anthropics/claude-for-legal names two recent touchstones for copyright fair use: *Google LLC v. Oracle America, Inc.*, 593 U.S. 1 (2021), and *Andy Warhol Found. for the Visual Arts, Inc. v. Goldsmith*, 598 U.S. 508 (2023). It tells Claude to flag the transformativeness analysis carefully. The reason it gives is that *Warhol* narrowed the scope of transformative use and is still being applied by lower courts.